**Q: When Claude starts a subagent, how can my Python Agent SDK code separate the subagent's output from the main conversation's?**

Check `parent_tool_use_id` on each `AssistantMessage`, the dataclass for assistant responses. Messages from the main session have `None` there. For a subagent that Claude started, the field holds the ID of the tool call that first started that subagent, so it also works as a key for grouping that subagent's messages:

```python
if isinstance(message, AssistantMessage):
    if message.parent_tool_use_id is None:
        print("main:", message.content)
    else:
        print("subagent", message.parent_tool_use_id, message.content)
```

`UserMessage` has a field with the same name but a different description: on that class it's the tool use ID when the message is a tool result response.